# Worked example: bringing a session back after a restart

A build assistant uses the TypeScript Agent SDK with `CLAUDE_CODE_RESUME_INTERRUPTED_TURN`. Its host restarts in the middle of a turn, and the assistant resumes the session by ID.

**Outcome 1: the turn continues.** On Agent SDK v0.3.268 or later, Claude Code labels the continued turn with `resume_reason`, a short lowercase token that says why this turn picks up an interrupted one. `interrupted_turn` is one such value. The assistant uses it to keep new output apart from the first attempt's:

```typescript
if ("resume_reason" in message) {
  console.log("continued turn:", message.resume_reason);
}
```

The log line fires for the continued turn's result, success or error, even if the result has no `user_message_uuid`. Among reply frames, it fires for those carrying `user_message_uuid`, the echo of the answered message's `uuid`.

**Outcome 2: Claude Code refuses to start.** The assistant has `CLAUDE_CODE_STARTUP_FAILURE_RESULTS` set to `1` in `env`, so it receives an `error_during_execution` result with `startup_failure_reason` (Agent SDK v0.3.274 or later). Four values concern resuming:

| Value | What happened |
| :- | :- |
| `session_held_by_background` | The conversation being resumed or continued is running as a background session |
| `resume_target_not_found` | No conversation could be loaded for that session ID (Agent SDK v0.3.334 or later) |
| `worktree_resume_refused` | The worktree failed its safety checks, or the resume was started from inside it |
| `worktree_unverified` | The worktree couldn't be verified right now |

For `worktree_unverified` the assistant tries again, since that may succeed. For `worktree_resume_refused` it shows `errors`, which states whether repeating the same resume proceeds without the worktree.